At a bike-rental company, a morning support agent leaves notes for the evening shift, and the app passes each note to Claude Opus 5.6 in a system message. When the note lands immediately after a booking lookup returns, the assistant sometimes carries on as if nobody had mentioned the waived late fee.

The position of the message matters. In a system message right after tool results, Claude Opus 5.6 might ignore text such as a decision or a handoff note. Open that system message with a line that introduces the text.

Instead of sending only this:

```text
Late fee waived for this rental.
```

send an introduction first:

```text
The following is a handoff note from the morning support agent.
Late fee waived for this rental.
```

The same treatment suits a decision, such as a manager's approval of a refund, when it is inserted directly after tool results.